A charge can land on the wrong organization with nothing in the Claude API response to warn you. In the Linked billing beta, this happens when a customer-billed request carries another linked customer's profile in the `anthropic-user-profile-id` header: that other customer's organization pays. The safeguard is to verify the user profile ID before every request goes out. Keep in mind during trials that requests billed to your test customer are paid in real money.